**`Marketplace "<name>", which managed settings declare, stands from another source and cannot be taken back while its declared source is unreachable`**

This Claude Code plugin error concerns a marketplace, which is a catalog that Claude Code installs plugins from. Your organization declares the marketplace in managed settings, but Claude Code couldn't reach the declared source, so it has not replaced your marketplace with the declared one. Restore your access to the declared source, then start a new interactive session so the replacement can happen. Your administrator can tell you what the declared source is if you don't know.